**`max_turns` and `model` when upgrading from beta**

`max_turns` and `model` are examples of CLI options that beta workflows of the Claude Code GitHub Action set as their own inputs. Upgrading from `anthropics/claude-code-action@beta` to `@v1` means moving such options into `claude_args`, the input that accepts any Claude Code CLI argument. There, `--max-turns` limits conversation turns and `--model` selects the model.

```yaml
claude_args: "--max-turns 5 --model claude-sonnet-5"
```